**Q: I assume that when I upload outside counsel's status memo to the integration-management skill, anything it can't match to the tracker gets dropped. Correct?**

No. In an upload update, which is part of Mode 4 of the integration-management skill in Anthropic's corporate-legal plugin, unmatched items are flagged rather than dropped. The skill tells Claude to read the status document sent by a workstream owner or outside counsel and match the items it describes to existing entries in the post-closing integration tracker. Matching is done by counterparty name or by workplan item description, and Claude then updates the status fields. Any item with no matching tracker entry gets a flag, because it may be a new item to add.